How much did the meal-kit company's support bots cost last month, and which agents are currently defined? A developer answers this by hand every few weeks and would rather build one overview page.

A single read role on Claude Platform on AWS can feed it. The `Get*` and `List*` IAM wildcards, included in `AnthropicReadOnlyAccess`, `AnthropicInferenceAccess` and `AnthropicLimitedAccess`, let a principal read each Claude Managed Agents agent and environment, every user profile in the account, and the organization's usage and cost data. The usage and cost figures come from `GET /v1/organizations/analytics/usage` (`ListAccountUsage`) and `GET /v1/organizations/analytics/cost` (`ListAccountCost`).

One item has a condition: the organization's Activity Feed is readable through the wildcards only if the Compliance API is on. The page makes no model calls, so `AnthropicReadOnlyAccess` covers it. A custom policy listing individual actions would grant less.